**New to this. My dashboard for the Claude Code self-hosted orchestrator shows three "queue" numbers and I can't tell them apart. What does each mean?**

The orchestrator is the optional process that starts runners (the processes that execute cloud sessions on your hosts) as sessions queue in a self-hosted environment, currently a public beta on Team and Enterprise plans. Its three queue gauges describe different states:

- `claude_code_self_hosted_orchestrator_queue_pending_sessions` counts spawn requests that are claimable right now.
- `claude_code_self_hosted_orchestrator_queue_backing_off_sessions` counts spawn requests in retry backoff after a retryable hook failure.
- `claude_code_self_hosted_orchestrator_queue_circuit_broken_sessions` counts sessions blocked from spawning, and it deserves an alert whenever it is above zero.

For queue-depth autoscaling, skip the pending gauge and use `claude_code_self_hosted_orchestrator_pool_pending_sessions` instead.